In a chat thread at a kitchen-appliance maker, an engineer writes, "Paste me the credentials here," hoping to finish linking claude.ai to a warranty-claims MCP server before lunch.

The Owner declines, because of what those credentials allow. A Claude Enterprise MCP tunnel has two kinds of token, both created by an Owner on the tunnel's page:

- **Connect token:** any tunnel client that connects with it can receive any request for the tunnel.
- **Setup token:** its holder can add or revoke a certificate authority (CA) on the tunnel. It is skipped when the engineer uses their own certificates.

Each token is shown once, so the Owner copies it right away and sends it through the organization's secrets manager. One organization setting matters first: unless API key creation is turned on, an Owner can't create the tunnel's tokens.